A rule that compares a Microsoft Purview sensitivity label by name alone can miss a file whose label is stored only as a GUID. For the Claude Office add-in, a statement holding a name rule like the one below with no `mip_label_guid` rule beside it gets a build warning.

```json
{ "type": "mip_label_name", "startsWith": "Confidential - " }
```

Grammar mistakes are flagged per statement too: an operator that is missing or duplicated, a resource type or identifier type that is unknown, an `effect` that is bad, or `file_path` used on `uploaded_file`. All of these warnings come from the claude-for-msft-365-install plugin's build script when it checks the `access_policies` value.